"Say what you're about to do before you begin, and update me regularly as you go" is the kind of request that keeps a long agent run readable for its user. The first half produces an opening line ahead of any tool call. The second half produces progress updates while the calls continue. Claude Fable 5.2 is a model that benefits from both, since it might begin calling tools unannounced and sometimes reports little during long sequences of calls.